**Q: Just checking: if I use Claude inside Slack, it can't read channels that I'm not allowed to see, correct?**

A: Correct. Anthropic stated in its October 1, 2025 announcement that Claude in Slack, the app that brings Claude into a Slack workspace, searches only the public and private Slack channels you have access to. It accesses just the channels and conversations you have permission to view, and it respects all existing Slack permissions. A private channel you have access to is therefore within its reach when you ask for help, while a private channel you have no permission to view stays outside what Claude can search on your behalf.